How do you know that a newly deployed Claude Enterprise MCP tunnel works? Three things must line up in the log of its proxy, `mcp-proxy`, after a member asks Claude to use a connector's tool. A `request completed` line shows the connector's hostname in `request_host`, the line is from the time of the member's request, and the MCP server's response in `status` is either `200` or `202`.

```bash
docker compose logs --since 2m mcp-proxy | grep "request completed"
```

On Docker Compose, the command above prints those lines when run within 2 minutes of the call.